For search and retrieval over patent and IP-legal sources from inside Claude, the Claude marketplace on claude.com lists a connector whose tagline reads "Patent search, file history, and litigation tools." That connector belongs to DeepIP, which the listing describes as an AI patent intelligence platform. Searching those sources and fetching material from them is the job the DeepIP connector does for Claude.